At a logistics company, all Claude Code usage goes through Amazon Bedrock. Wei, a QA engineer there, has seen a colleague at another firm ask Claude to open a web app and read its console errors, and he wants the same for his release checks.

What he saw is Claude Code's Chrome integration, which automates the browser through the Claude in Chrome extension. It isn't supported through third-party providers like Amazon Bedrock, Google Cloud's Agent Platform, or Microsoft Foundry. Because Wei reaches Claude exclusively through one of those providers, he needs a separate claude.ai account to use it. The integration requires a direct Anthropic plan (Pro, Max, Ultra, Team, or Enterprise) and signing in to Claude Code with `/login`. With those in place and extension version 1.0.36 or later installed, `claude --chrome` starts a connected session.